At renewal time, a city transit agency sends two requests to the maker of its Claude-based rider-information assistant. It wants a say in who holds the safety data, and it wants anything flagged by safety monitoring looked at by its own people or the vendor's, not Anthropic's.

Enterprise Frontier Safeguards (EFS) answers both. It suits customers who want to choose who holds their safety data, and customers who want the platform's team or their own team to review what monitoring finds.

The two choices move together. Safety data goes to a bucket held by the vendor or by the agency, and whoever holds the bucket does the reviewing. Offering EFS to customers is in beta, the vendor needs Anthropic's approval to offer it, and it is for eligible customers using supported models.